**Retrieving an agent's deliverables in Claude Managed Agents**

Getting finished files out of a Claude Managed Agents session involves the Files API, with the session's ID supplied as a scope: `?scope_id=<session_id>`. A session is one running agent instance with its own sandbox. The other half of the convention concerns where the agent saves its results inside that sandbox. Deliverables go in this folder:

```
/mnt/session/outputs/
```